**Q: Before I ship this: any traps in pulling the tool call and the closing message out of Claude's responses in Python?**

The one to avoid is reading by position. A Claude API response keeps its blocks in the `content` array, and text blocks might come ahead of the `tool_use` block (the block that names the tool and gives its arguments). Select by each block's `type` instead. The same scan works on the follow-up response that arrives after you return the tool result, this time looking for `"text"`:

```python
tool_use = next(block for block in response.content if block.type == "tool_use")

final_text = next(block for block in followup.content if block.type == "text")
print(final_text.text)
```

`response` is the reply that requested the tool, and `followup` is the reply to your `tool_result`.